How many requests went through a teammate's personal key last week? Filtering by actor with the key's ID won't answer that in Claude's beta Usage and Cost Analytics API, because a personal key's requests are attributed to its linked user, just as a service account key's go to its service account. `actor_ids[]=apikey_...` finds only requests attributed to the key itself, as happens with legacy workspace keys. Filter with `api_key_ids` instead, shown here in the Python SDK:

```python
import anthropic

client = anthropic.Anthropic()

rows = client.beta.organization.analytics.usage.list(
    starting_at="2026-09-01T00:00:00Z",
    ending_at="2026-09-08T00:00:00Z",
    api_key_ids=["apikey_01Rj2N8SVvo6BePZj99NhmiT"],
)

for row in rows:
    print(row.usage.requests)
```